**Q: I remember Sim Francisco winning Anthropic's Opus 4.8 hackathon in San Francisco. Is that right?**

Not quite: Sim Francisco finished second. Anthropic's article of June 17, 2026 listed the three winning teams of the Claude Opus 4.8 Build Day hackathon in this order. First place went to Tekton, a 3D reconstruction platform for historic buildings made by Holly Tang and Austin Burgess. Sim Francisco, a model of San Francisco's population built by Tanmayi Priya Dasari and Tejas Prabhune, took second place. Third place went to Custom Universe, from Jake Stevens and Mauricio Pereira, which turns a phone photo into an editable 3D scene.